`hookSpecificOutput` is the object in which a Claude Agent SDK `PreToolUse` hook (a callback that runs before a tool call) must place `updatedInput`, the replacement arguments for the tool. If `updatedInput` sits at the top level of the returned value instead, the modified input isn't applied. The same object also needs `hookEventName`, which identifies the hook type that the output belongs to. In TypeScript, the correct shape is:

```typescript
return {
  hookSpecificOutput: {
    hookEventName: "PreToolUse",
    permissionDecision: "allow",
    updatedInput: { command: "new command" }
  }
};
```